# Design note: a scheduled rate limit report on GitHub Actions

**Goal.** A scheduled job reads organization and workspace rate limits from the Claude Admin API and groups them by limit group type.

**Authentication.** The job uses workload identity federation, where the SDK or the `ant` CLI exchanges the job's JWT for an access token. One property drives the layout: a JWT that has a `jti` claim is, by default, good for one use, and GitHub Actions tokens have that claim. Two layouts handle it.

- *One Python SDK process.* The job writes a fresh JWT to the path in `ANTHROPIC_IDENTITY_TOKEN_FILE` before the process starts. If the run lasts long enough for the SDK to refresh its access token, another fresh JWT must be in the file before that refresh.
- *Several `ant` commands.* Running `ant beta:organization:rate-limits list` and then `ant beta:organization:workspaces:rate-limits list` starts separate processes. A federation profile suits this better than the federation environment variables, since it keeps the access token from one command to the next.

We chose the single process, which calls `client.beta.organization.rate_limits.list(model=..., group_type=...)` and `client.beta.organization.workspaces.rate_limits.list(workspace_id)`.

**Response parsing.** The job pins an SDK release that sends API version `2026-10-21`. On that version the request and response spellings differ. The filter remains the `group_type` query parameter, while each rate limit in the response reports its type at `group.type`. The old `group_type` response field is absent, and the API raises no error about it. The same shape applies to the response from setting a workspace's limits.

**Debugging.** Anyone who reproduces a call with curl must send `anthropic-version` each time. Using `2026-10-21` makes the output match what the job sees.